A boutique owner once advertised a weekend sale on the Tuesday after it ended, and she doesn't want a drafted schedule to repeat that mistake.

The social-content-engine skill in Anthropic's Small Business plugin tells Claude to flag conflicts in the content calendar before presenting it to the owner. It names three kinds: two posts on the same day for the same product, a promotional post landing on a holiday, and a sale post dated after the sale ends. Her Tuesday post is the third kind. If a draft month also put two posts about the same jacket on one date, or scheduled an offer on a holiday, those rows would be flagged too. The timing is part of the instruction: the check comes before the calendar is presented.